Suppose the container of an Anthropic Cloud environment must call `api.example.com` while running under a limited network policy. The beta Claude API lets the developer specify such reachable domains as an array of strings when creating the environment with `POST /v1/environments`. That array sits inside `networking`, next to `"type": "limited"`, and its name is `allowed_hosts`.

```json
{
  "name": "single-host",
  "config": {
    "type": "cloud",
    "networking": {"type": "limited", "allowed_hosts": ["api.example.com"]}
  }
}
```